**Stdio Security in plugin-dev's mcp-integration skill**

"Stdio Security" is a four-item list in the server types reference of the mcp-integration skill, part of the plugin-dev toolkit in anthropics/claude-plugins-official. It applies to stdio servers: Model Context Protocol (MCP) servers that Claude Code spawns locally as child processes and talks to over stdin and stdout. The list recommends that plugin developers validate command paths, refrain from executing commands provided by users, limit access to environment variables, and restrict access to the file system.